**On Claude Platform, can I turn off Anthropic Human Review for one workspace as an experiment without leaving anything permanent behind?**

No, it leaves a lasting change. On Claude Platform, and on Claude Models on Google Cloud (Anthropic managed), turning off Anthropic Human Review for a workspace switches on Access Transparency there. That feature records Anthropic personnel access to the data it covers, and it can't be turned off afterward.

Those two platforms have three triggers in total, each acting on a single workspace: turning on Enterprise Frontier Safeguards (EFS, in beta), attaching a customer-managed key, or turning off Human Review. A company that offers EFS to its customers has different rules in the organization that carries its customers' traffic.